# How to supply a client secret with a helper script in Claude Desktop

Follow these steps when a remote managed MCP server, set up in the Enterprise Admin Console, uses an identity provider that requires a registered OAuth client and rejects token requests lacking the client secret. They apply to every such client except a Google Desktop app client, the only kind whose secret the console stores. In all other cases the secret remains on the device.

1. At the identity provider (the vendor's OAuth service, such as Box), register an OAuth client with the redirect URI `http://127.0.0.1:53280/callback`. Note its client ID and secret.
2. Write a script whose stdout is exactly one JSON object:

   ```json
   {"clientSecret": "…"}
   ```

   It has 30 seconds to finish and must exit with code `0`.
3. Install the script on every device, in a folder that only administrators can change. Use your device management for this, because the console keeps just the path and does not deliver the script.
4. In the console's **Connectors** page under **Desktop 3P**, find the entry under **Managed MCP servers** and set **OAuth** to **Bring your own client**.
5. Enter the client ID in **Client ID** and the script's full path in **Client secret helper script**. Leave **Client secret** blank; the secret belongs in one of the two fields, not both.
6. Fill in **Authorization server** with a JSON array holding the issuer exactly as its metadata states it. For Box, that is `["https://api.box.com"]`.

The script does not run once and stop being needed. Claude Desktop runs it whenever the server connects and whenever the sign-in is refreshed in the background, so it has to stay in place on each device.